**I assumed Claude Haiku 4.5 on Google Cloud's Agent Platform is just `claude-haiku-4-5`, following the pattern of `claude-haiku-5-5`. Is that right?**

The listed ID is longer than that. Older models on Claude Models on Google Cloud (Google managed) carry an `@` sign followed by a date, so Claude Haiku 4.5 is `claude-haiku-4-5@20251001`.

Four deprecated models use the same form:

- Claude Opus 4.5: `claude-opus-4-5@20251101`
- Claude Opus 4.1: `claude-opus-4-1@20250805`
- Claude Opus 4: `claude-opus-4@20250514`
- Claude Sonnet 4: `claude-sonnet-4@20250514`

Claude Haiku 4.5 is the one dated ID that is not marked deprecated. Copy the whole string, date included, into the SDK's `model` value, or into the endpoint URL if you use cURL.